A podcast producer finds a show-notes workflow for Claude on a forum, and the same day a coworker sends her another. She is inclined to switch both on and see what happens. Both are skills, bundles of files that teach Claude a workflow, and skills should be installed only from trusted sources. Anything from a less-trusted source needs a review before it is enabled, and that includes a skill shared by a colleague.

She starts by reading the files bundled in each skill to understand what it does. Code dependencies deserve particular attention, as do bundled resources like images or scripts. She also looks for instructions or code telling Claude to connect to potentially untrusted external network sources.